**Is there a recommended way to structure financial analysis in Claude, or do I just start asking questions?**

Claude Academy's tutorial "Financial analysis workflows with Claude" recommends working in three phases. First comes Retrieve, where Claude pulls data from integrated sources. Next is Analyze, where Claude works through that information to generate insights. Last is Create, where Claude turns the findings into professional deliverables that support a decision.

The sequence mirrors traditional analytical workflows, running from data retrieval through systematic analysis to a finished output. It helps keep the work complete while staying flexible enough for different goals, such as a single-company investment memo, a competitive analysis presentation, or a portfolio performance review.